**Q: I keep correcting my agent and it keeps making the same mistakes the next day, which is maddening. I read that Warp ran into something similar. What did they decide was actually going wrong?**

A: Warp, the AI-powered terminal and agentic development environment, concluded that the real issue was lost feedback. Whatever an agent's purpose, the feedback people give it typically disappears when the session ends, and that removes critical context from the agentic loop. The team reached this view after prompt rewrites and better context files failed to fully fix its internal code review agent. Its solution was a framework based on Agent Skills, file-based encodings of knowledge kept outside the raw prompt. In that framework feedback compounds over time, so it continually refines the agent's output. Anthropic described the approach in an article dated August 26, 2026.